When a tool's `ceiling` is `deny` at the `tool.check` event in Claude Code, three kinds of caller are turned away in an organization under HIPAA: a person's mod (plugin), a built-in mod, whatever road either takes, and a settings `mcp_tool` hook that is not known to belong to the organization. That hook gets skipped, and the call it was guarding continues. Each refusal states the tool's name. This work falls to `blocked-tool`, the rule in `hooks/rules/blocked-tool.ts` of the `hipaa-default` mod.